**`app.downloadFile` with one refused file among several**

`app.downloadFile` (`@modelcontextprotocol/ext-apps` 1.1.2 or later) lets an MCP App, an MCP server's interactive UI in Claude, send several files in one request. A single refused file sinks all of them: Claude rejects the entire request, shows no **Download file** dialog, and returns a result with `isError: true`. In this TypeScript example, the blocked `.js` file means the CSV isn't saved either:

```ts
const { isError } = await app.downloadFile({
  contents: [
    { type: "resource", resource: { uri: "file:///report.csv", mimeType: "text/csv", text: "item,quantity\nmilk,2\n" } },
    { type: "resource", resource: { uri: "file:///helper.js", mimeType: "text/javascript", text: "console.log(1);" } }
  ]
});
// isError is true
```